**Decision guide: how should a SPIFFE workload hand its JWT-SVID to an Anthropic SDK?**

A workload using Workload Identity Federation with SPIFFE presents a JWT-SVID (a signed JWT naming the workload) to Anthropic in exchange for a Claude API access token. The SDK gets that JWT from a token provider function or from a file.

**Your service is in Go.** The go-spiffe library has a mature Workload API client, so you can drop spiffe-helper, the tool that keeps a token file fresh. Create a source with `workloadapi.NewJWTSource(ctx)` from `github.com/spiffe/go-spiffe/v2/workloadapi`, and add `defer source.Close()`. The provider is a `func(ctx context.Context) (string, error)` that calls `source.FetchJWTSVID(ctx, jwtsvid.Params{Audience: "https://api.anthropic.com"})` and returns `svid.Marshal()`. With that function named `fetchJWTSVID`, the SDK `github.com/anthropics/anthropic-sdk-go/v2` takes it like this:

```go
client := anthropic.NewClient(
	option.WithFederationTokenProvider(fetchJWTSVID, option.FederationOptions{
		FederationRuleID: os.Getenv("ANTHROPIC_FEDERATION_RULE_ID"),
		OrganizationID:   os.Getenv("ANTHROPIC_ORGANIZATION_ID"),
		ServiceAccountID: os.Getenv("ANTHROPIC_SERVICE_ACCOUNT_ID"),
		WorkspaceID:      os.Getenv("ANTHROPIC_WORKSPACE_ID"),
	}),
)
```

Requests through `client.Messages.New` need no further change.

**Your service is in Python.** The py-spiffe library is also mature, and the Python SDK accepts a token provider.

**Your service is in another language.** Fetch the JWT-SVID with the runtime's SPIFFE Workload API client, or run `spire-agent api fetch jwt`. Write the token to a file and point `ANTHROPIC_IDENTITY_TOKEN_FILE` at it. The Java SDK accepts no token provider, so Java uses the file.

**You chose the command line.** The Workload API attests whichever process calls it, so location matters. On Kubernetes, run the command in a pod that meets the registration entry's selectors and mounts the agent socket. On VMs and bare metal, run it as the user or process matching the entry's `unix:` selectors. An unattested host shell gets `no identity issued`.